Searching Our World in Data's published charts, explorers and articles, fetching their underlying data and metadata, embedding charts and citing the original sources are all handled by one skill. The Claude marketplace plugin called Our World in Data lists exactly one included item for these tasks, and that skill's name is `owid`.